**Whose rights do Claude's commands have?**

Hana, an infrastructure engineer, logs in to a macOS build machine with an account that may run several commands through `sudo`. She assumes that the scripts and tool servers Claude launches there get a separate, weaker account.

They do not. In an SSH remote session in Claude Desktop on third-party (3P), version 1.40609.0 or later, the Claude Code engine runs on the host while the interface stays on her device. On a Linux or macOS host, the shell commands and MCP servers that the engine starts there also start as the SSH user, like the engine itself.

Hana should review her account's rights on that host, `sudo` rules included. Commands, hooks, and local MCP servers running as the SSH user may also be able to use AWS, Azure, or Google credentials that are already on the host.